When data break the assumptions behind a statistical model, the fallback in protocols drafted by the clinical-trial-protocol skill in Anthropic's anthropics/healthcare repository is a transformation or a nonparametric test. Violations are detected with Shapiro-Wilk and Q-Q plots for normality, Levene's test for equal variance across groups, and Schoenfeld residuals for proportional hazards. The adjustment variables are fixed in advance and include age, sex, stratification factors and the baseline primary endpoint value. All of this sits in the skill's general statistical approach, subsection 9.4.1.